Right after launching Claude Desktop, a web developer finds that Web Fetch is off and that previews in his Code session act as though no hosts are allowed. His company's bootstrap server, the HTTPS endpoint that supplies each user's configuration, hasn't answered yet.

Two saved marks cause this. Claude Desktop keeps a small record from the last response it applied, and the record can hold:

- A mark that `allowedEgressHosts` limits hosts. With it, the app treats the list as empty for previews in Code sessions until it applies a response, unless the device's own configuration sets `allowedEgressHosts`.
- A mark that the organization's own MCP server handles Web Fetch. With it, Web Fetch stays off until the app applies a response, unless the device's own configuration sets `managedMcpServers`.

Both effects end when the app applies a response. His administrator can avoid them earlier by setting those two keys in the device's own configuration.